# Lab: comparing two models on the same agent task

**Goal.** Run one task as two Claude Managed Agents sessions on different models, then compare the results in the Claude Console.

**Prerequisites.** Managed Agents is a beta feature on both the Claude API and Claude Platform on AWS, with the beta header `managed-agents-2026-04-01`. The comparison steps use the Console session viewer, which requires the Developer or Admin role.

**Pick two supported models.**

- Haiku: `claude-haiku-4-5-20251001`, `claude-haiku-5-5`
- Sonnet: `claude-sonnet-4-6`, `claude-sonnet-5`, `claude-sonnet-5-5`, `claude-sonnet-5-6`
- Opus: `claude-opus-4-5-20251101`, `claude-opus-4-6`, `claude-opus-4-7`, `claude-opus-4-8`, `claude-opus-5`, `claude-opus-5-5`, `claude-opus-5-6`
- Mythos: `claude-mythos-preview`, `claude-mythos-5`, `claude-mythos-5-1`, `claude-mythos-5-2`
- Fable: `claude-fable-5`, `claude-fable-5-1`, `claude-fable-5-2`

One possible pair is `claude-sonnet-5-6` and `claude-opus-5-6`.

**Collect evidence from each session.**

1. *Setup and deliverables.* In the viewer's Inspector side panel, open the Resources tab. Confirm that both sessions had the same files, repositories, and memory stores mounted (each appears at its container path) and the same skills attached. Then note the files each agent wrote to `/mnt/session/outputs`. For memory stores, the tab also shows the memories and the changes the session made to them.
2. *Tool use.* Record the call counts, failures, and median duration from the Tools tab, which covers the tools the session's agents are configured with. When a number differs between runs, select that tool, look through its calls, and jump to one in the transcript.
3. *The conversation.* Read the transcript, which is grouped by model request and includes thinking, tool calls with inputs and results, and message text. Filter the events, then copy or download them as JSON for a side-by-side comparison.

**Report.** State the exact model ID next to every observation.